Suppose Claude requests a `write_file` call and a second call that relies on it, both in one response. The application may run them one by one and halt when the write fails, because the Claude API leaves ordering to the developer, apart from the computer use and browser use tools, which require exactly this approach. The call that never ran is answered with a brief explanation:

```json
{"type": "tool_result", "tool_use_id": "toolu_02", "is_error": true, "content": "Not executed: the preceding write_file call failed."}
```

Setting `is_error: true` on the `tool_result` marks the skipped call.